**How to Set Up Claude.ai Before Asking for a Research Presentation**

Claude builds slide outlines and speaker notes from the materials and tools that you give it. These steps prepare a chat in Claude.ai for that job.

1. **Gather the required files.** You need the research paper, any research data files that are separate from the paper, and the assignment rubric.

2. **Upload them.** Click the (+) button in the chat bar to browse through your files. Dragging and dropping the files into the chat box area is the alternative method.

3. **Enable Google Drive.** With the Google Drive integration turned on, Claude can pull relevant files itself, without manual uploads. This suits research materials that already live in Drive.

4. **Connect Canva.** The Canva connector is what lets Claude generate a complete slide deck. You open that deck directly in Canva and edit it there, changing the design, stressing the points that matter most and applying your own visual style.

5. **Describe the presentation.** State how long you have, who will be listening and how many people will present. A group might write that four presenters share 12 minutes in front of professors and students.

6. **Make the request.** Ask Claude to extract the key findings and to create structured presentation materials from the paper and any supporting data.

The two connections serve different ends of the workflow. Google Drive brings research files into the conversation, while Canva is where the generated slides are opened and refined.